**Four Outcomes of a `--transform` Path in `ant`**

The `--transform` flag of `ant`, the Claude API's CLI, takes a GJSON path and reshapes a response before printing it. On a list endpoint the path is evaluated once per item, and the envelope that wraps the items is ignored unless `--format raw` is set. This command therefore keeps three fields of every agent (agents are a beta resource):

```bash
ant beta:agents list --transform "{id,name,model}" --format jsonl
```

```jsonl
{"id": "agent_011CYm1BLqPX...", "name": "Docs CLI Test Agent", "model": "claude-opus-5-6"}
```

A path can also select nothing, for example because a field name is misspelled. The result then depends on the command:

| Command | Result when the path matches nothing |
| --- | --- |
| Returns one resource | Exit code 1, empty stdout, error and body on stderr |
| Creates or changes a resource | The same failure, but the creation or change still takes place |
| List with `--format raw` | Exit code 1, empty stdout, error and body on stderr |
| Any other list, or a stream | No failure; the unmatched item prints whole |

The second row deserves attention. The path is applied to a response, so the request has already been sent when the mismatch is found. The fourth row is the quiet case: nothing in the exit code signals the mistake, and the output simply contains complete items.

Reading stderr shows which fields the body actually has. For a deeper look, `--debug` writes the entire HTTP request and response to stderr. Error responses have their own pair of flags, `--format-error` and `--transform-error`, which act like `--format` and `--transform`.